`availableModels` in Claude Code managed settings filters which models appear in the model picker, and its managed value replaces lower settings layers rather than merging with them. Adding `enforceAvailableModels` also constrains the auto-selected default model. A separate key, `maxEffortLevel`, caps the effort level, either for every model or per model, and it works on every provider.